Before writing any code, the maintainer of an open-source static site generator sketches a coding agent on a whiteboard. Claude Fable 5.1 will be the lead agent and will delegate plugin fixes to subagents, which are helper agents. He wants the lead to stay productive in the meantime and asks what his harness, the program around the model, has to contain.

Three pieces make this work with Claude Fable 5.1:

1. A tool that starts a subagent and returns immediately.
2. Delivery of each subagent's result to the lead in a later `user` message, once the result is ready.
3. A separate tool that the lead can call to wait for a result.

On coding tasks, this arrangement lowers average time to completion at similar quality, token usage, and cost, although the model still often waits.